**Q: The Claude API says my thinking block "is bound to a different conversation". What does that mean, and how do I find what changed?**

On Claude Sonnet 5.5, a thinking block is tied to the prefix that produced it (system prompt, tools, earlier messages), and something in that prefix differs. The 400 error reads:

```
messages.1.content.0: Invalid `signature` in `thinking` block. The block is bound to a different conversation. Remove the block, or set `thinking.block_binding.prefix_mismatch_behavior` to "drop_block". Content before this block differs from when it was created, first at `messages.0.content.0`.
```

The final path names the first place where content differs, here the opening user message. The error offers two fixes: remove the block, or switch to `"drop_block"` (beta header `thinking-binding-controls-2026-08-01`). Either way Claude continues without that reasoning. Accounts created on or after August 31, 2026 see this error by default; older accounts opt in.